**Completion, diagnostics and refactoring for C# source files**

Refactoring, hover documentation, navigation between symbols, diagnostics in real time and intelligent completion of code can all be added to Claude Code for files ending in `.cs`. According to the plugin's listing on claude.com, this set of features arrives with one language server integration powered by csharp-ls. The plugin that provides it is C# LSP, identified in the marketplace as `csharp-lsp`.